Research preview tunnels in claude.ai are MCP tunnels with a separate procedure, upgrading from research preview, which an operator should read before configuring the Claude Enterprise MCP tunnel stack. The tunnel's page identifies them. It displays a **Beta** badge, or it shows **Beta token**, or it has no **Connect tokens** section. Any one of the three signs is enough.